# Runbook: before removing a value from `allowed_inference_geos`

Narrowing a workspace's `allowed_inference_geos` list can interrupt Claude Managed Agents sessions that are already in progress. This runbook is for the administrator making that change.

**Background.** An agent can carry a pin: an `inference_geo` value inside its `model` object that fixes which geography serves its model requests. The platform compares the pin with the workspace allowlist three times over: on saving the agent, on creating a session from it, and on each turn a session serves. Existing pins get no exemption when the list shrinks, since workspaces depend on these checks for compliance. Once a pin is disallowed, the agent yields no new sessions and its running sessions refuse further turns.

**Steps.**

1. List the agents pinned to the value being removed. If `"global"` is leaving the list, look for definitions like this one:

   ```json
   {"id": "claude-opus-5-6", "inference_geo": "global"}
   ```

2. Check the code that creates sessions. A `model` override at session create can set a pin for a single session, so agent definitions alone may not show every affected session.
3. Let affected sessions finish first. A session keeps the same pin from creation to end, so it cannot be moved to another geography partway through. Unfinished work has to continue in a new session with an allowed pin.
4. Update multiagent setups as a group. The coordinator and every member of its roster must share one pin value, or all must have none. Re-pinning only some of them to `"us"` leaves the roster non-uniform.
5. Narrow the allowlist after new sessions are starting from the updated agents.